Three common wishes about the Claude Code terminal each map to one line of `settings.json`. If the rotating tips beneath the spinner are unwanted, `"spinnerTipsEnabled": false` removes them from view. A light color scheme that is friendly to colorblind users comes from `"theme": "light-daltonized"`. Developers who prefer to edit their prompt with Vim keys add `"editorMode": "vim"`. Placed in `~/.claude/settings.json`, these choices carry over to every project you open.